A contractor has inherited a client's infrastructure files, which set up the client's Anthropic organization. She has read the short example in the README and now wants two things: a full guide, and a place to look up each item that the files declare.

The Anthropic Terraform provider, which manages an Anthropic organization and its Claude Managed Agents resources as code, is documented in two places. The full documentation is at platform.claude.com/docs/en/cli-sdks-libraries/sdks/terraform. The Terraform Registry has a reference page for every resource and data source, at registry.terraform.io/providers/anthropics/anthropic/latest/docs.

She reads the platform.claude.com page for the complete documentation. When she meets a particular resource in the client's files, such as `anthropic_workspace`, she opens its reference page on the Terraform Registry. For complete configurations to compare against, the GitHub repository anthropics/terraform-provider-anthropic has an `examples` directory.